A freelance developer inherits a client's JavaScript and TypeScript project spread over dozens of folders. Before changing a pricing function, he needs to know where it is defined, which other files use it, and whether his edits break anything. The TypeScript LSP plugin for Claude Code addresses each of these needs. It enables intelligent code navigation through three features. Go-to-definition leads from a use of a name to the place where it is defined. Find references locates the places where a name is used. Real-time error checking reports problems in the code. All three work across the entire project, so the freelancer's search is not limited to the one file he happens to have open.